**Q: Before we file for a client, I like to be sure the books are in decent shape and the important accounts are set up properly. Can the Dext connector help Claude with that check?**

It can, through what its Claude marketplace listing calls data health features. The Dext connector for Claude surfaces active insights by severity and lets you review workflow checks. It also verifies that critical accounts are configured correctly before you file. The listing names those critical accounts as PAYE, dividends, DLA and entertainment. Because the connector is read-only, it reports what it finds in Dext and the connected accounting software; it does not edit records or file the return.